**Q: We've run Adobe Journey Optimizer for a while and have plenty of leftover drafts. A colleague told me the plugin for Claude can find the stopped or orphaned ones. Is that right, and what else does it check?**

Your colleague is right, going by the Claude marketplace listing for Adobe Journey Optimizer (AJO). Surfacing stopped or orphaned drafts is one of four uses that the listing names. The other three are checking journey and campaign statuses, spotting channel configuration issues, and reviewing your orchestration portfolio. The listing says these come as plain-language answers drawn from AJO's retrieve APIs. One condition to keep in mind is that the listing states the AJO MCP server is in beta.